**Q: How does the host know which interface belongs to my tool? And does it have to wait until the tool runs before loading it?**

In MCP Apps, the interactive HTML interfaces that Model Context Protocol (MCP) servers show inside a chat, the link is a field in the tool description. A tool that supports MCP Apps includes `_meta.ui.resourceUri`, and its value points to a `ui://` resource, which is the UI for that tool. The host doesn't have to wait: since the reference is in the description, it can preload the resource before the tool is even called. Preloading enables features such as streaming the tool's inputs to the app.